During a code review at a remote fitness company, a tester raises a question about the usage tracker: what happens when a class finishes and some attendees have no recorded departure?

The webhook method in the Zoom plugin's minutes-calculation guide (`anthropics/knowledge-work-plugins`) handles this when the Zoom Video SDK `session.ended` event arrives. Any participant without a leave time is given the session's `end_time`:

```javascript
const endTime = new Date(object.end_time);
let totalMinutes = 0;

session.participants.forEach((participant, participantId) => {
  if (!participant.leaveTime) {
    participant.leaveTime = endTime;
  }
  const duration = (participant.leaveTime - participant.joinTime) / 1000 / 60;
  totalMinutes += duration;
});
```

In this code `object` is taken from the event payload and `session` is the tracked active session. Those remaining attendees are therefore counted through to the end. Once the participant-minutes (the sum of every participant's duration) are totaled, the handler pushes a usage record onto `usageRecords` and removes the session with `activeSessions.delete(object.id)`.